**Comparison: four model questions for MCP server evaluations**

To show what a good test question looks like, the evaluation guide in the anthropics/skills mcp-builder skill gives four samples. Each targets a different kind of MCP server and must be answered by an LLM using that server's tools.

| Server | Type of question | Work required | Answer |
|---|---|---|---|
| GitHub MCP | Multi-hop, needing deep exploration | Search for archived repositories, identify the most forked one, then look up its language | `Python` |
| Project Management MCP | Context understanding without keyword matching | Find a project described only as an "initiative focused on improving customer onboarding", then its lead's role | `Product Manager` |
| Issue Tracker MCP | Multi-step aggregation | Filter by date, priority and status, group by assignee, calculate rates, read timestamps, page through potentially many bugs | `alex_eng` |
| CRM MCP | Synthesis across multiple data types | Identify plan upgrades in Q4 2023, compare contract values, read the account's industry | `Healthcare` |

The samples differ in where the difficulty lies. The project question withholds the project's name, the GitHub and CRM questions put searches and comparisons ahead of the final lookup, and the issue tracker question demands calculation over many records.

They agree on two points. All four draw on historical or completed data, and all four end in one simple, verifiable value. That matches the guide's rule that a question must have a single, clear and unambiguous answer that can be derived with the server's tools.

The answers also vary in kind: a programming language, a role title, a username and an industry. The guide requires such diversity. A user might be answered by ID, user name, display name, first or last name, email address or phone number; a channel by ID, name or topic; a message by ID, string, timestamp, month, day or year.